A plugin version, in the Plugins API for Claude Enterprise organizations, is an immutable snapshot of a plugin's files from one upload. The API represents it as an object whose `type` is `plugin_version` and whose `id` begins with `pluginver_`, for example `pluginver_01Jd5sK2nQ8wE4rT6yU1iO3p`. Because the snapshot is immutable, changing a plugin's files means uploading another version rather than editing an existing one.